**Briefing for bookkeepers: questions about the payroll-prep run sheet**

*What is it?*
The run sheet is what a small business owner looks at before saying yes to a payroll run. Its format is defined in the run sheet format reference of payroll-prep, a skill in Anthropic's Small Business plugin, published in the anthropics/knowledge-work-plugins repository on GitHub. The plugin's README states that it does not provide financial, tax, legal or HR advice, and that the owner, and a qualified professional where appropriate, should review outputs before use.

*What does the owner see in chat?*
The chat summary carries four things: the totals block for the pay period, the variance line on change from the prior period, the cash line on funding the run, and the count of flags, which are problems noted against a person's pay.

*Where can a line be audited?*
The XLSX run sheet is built for that. It gives each person one row per pay type, and a detail tab lists every punch, so either the owner or the bookkeeper can trace any line.

*Could the employer tax figure be an estimate?*
The skill forbids that. Employer taxes are shown only when the payroll provider supplies them, and Claude is told never to estimate the figure. The skill's reasoning is that an estimated tax number looks precise and misleads an owner who plans cash around it.

*How is approval requested?*
A single question ends the sheet, stated as a total and a date. The sample names the people, hours, cash going out, pay date and open flags: "5 people, 230 hours, USD 10,652 out on March 20, with 2 flags still open. Stage it?"